Claude Platform docs URLs ending in `.md` on platform.claude.com return Markdown. A web fetch tool or `curl` can read them, and this is the fallback in two cases: the tools of the Claude Platform docs MCP server are not available, or a call to one of those tools fails. Attempt the fetch instead of assuming that it is blocked.

```bash
curl https://platform.claude.com/docs/en/about-claude/pricing.md
```